**Troubleshooting: a self-hosted Claude Managed Agents server won't start after a settings edit**

**Confirm the symptom.** On Docker Compose, `docker compose restart cma-server` succeeds whether or not the server starts. Run `docker compose ps cma-server` and check for `healthy`. Without it, work through the causes below.

**An unknown key.** The server refuses to start when its YAML settings file contains a key it doesn't recognize, and the error gives the key's location. Compare your spelling and nesting with `cma-server.example.yaml`, found at the top of the release archive, which annotates the common keys. If the key matches Anthropic's self-hosted documentation and is still rejected, the fix is to upgrade the server.

**A setting in the wrong place.** Settings labeled "environment only" stop startup if they appear in the file. Move them to variables. The reverse label, "file only," means that no variable exists for the setting.

**A setting for another backend.** Some settings work with just one provider, store or secret manager, and carry a label such as "`bedrock` only." Setting one while a different backend is in use prevents startup. Remove it.

**Unquoted text.** A text value that resembles a number or a boolean needs quotes in the file, as in `"0123"`. Left bare, it might keep the server from starting. On Kubernetes, Helm might instead alter the value and report nothing.

**Value formats to recheck.** Durations need a unit, as in `30s`, `5m` or `1h`. Integers are digits only, so `+10`, `010` and `1_000` all break the rule. A list is a YAML list in the file, and it becomes a comma-separated string only in an environment variable.